**It's been 45 minutes since we set up our bucket and I can't tell whether Anthropic Human Review is off yet. Where do I look, and when should I worry?**

Open the Workspaces page in the Claude Console, then the side panel of your Enterprise Frontier Safeguards (EFS, in beta) workspace. Anthropic Human Review is off when **Case review by** reads **My organization**. Turning it off can take up to 2 hours, so at 45 minutes you're still within the normal range. If the field doesn't read **My organization**, contact your Anthropic account team before you send real traffic to the workspace. With human review off under EFS, reviewing Safety Cases is your own team's job.